**Probabilities or labels from resolVI**

To plot refined cell types across a spatial sample, Anthropic's bio-research plugin takes labels, which come from `soft=False`; passing `soft=True` would give probabilities instead. The labels go into the `resolvi_celltype` column of `adata.obs`, and `sq.pl.spatial_scatter` colors the plot by that column. In the plugin's scvi-tools skill, both kinds of output are produced by the `predict` method of the trained resolVI model, called with `num_samples=3`.

```python
cell_type_labels = model.predict(adata, num_samples=3, soft=False)
adata.obs["resolvi_celltype"] = cell_type_labels
sq.pl.spatial_scatter(adata, color="resolvi_celltype")
```